Rule P9 of the k12-lesson-differentiation skill, in Anthropic's anthropics/k12-teacher-skills repository, applies when the curriculum behind a lesson is not confirmed. Confirmation means the teacher explicitly names the curriculum or the uploaded lesson references it. Without that, Claude must never name a specific curriculum, module, unit number, lesson number or proprietary routine name in the output or in any chat message, even if it is recognizable from training. The original lesson and the Learning Commons Knowledge Graph data inform the design without being cited.